RocketReach, available as a connector in the Claude marketplace, can enrich a list that a user already has. Its listing names four kinds of starting input for enrichment: LinkedIn URLs, names and employers, email addresses, or NPI numbers. Enrichment is one of five areas the listing says RocketReach powers, along with sales prospecting, lead generation, recruiting and research.